`renames` is a top-level map in `.claude-plugin/marketplace.json`, meant for cases where renaming a published plugin in the `claude-plugins-official` marketplace is genuinely unavoidable. Each entry pairs the old slug with the new one:

```json
"renames": {
  "old-name": "new-name"
}
```

The Claude Code plugin loader reads the map and, on the user's next sync, transparently rewrites the old slug to the new slug, so existing installs auto-migrate.